**Code review: `_meta.ui.csp` for an MCP App in Claude**

The change under review adds a content security policy declaration to a `ui://` resource of an MCP App, an interactive interface that runs inside a Claude conversation. The author submitted this object:

```json
{"_meta": {"ui": {"csp": {
  "connectDomains": ["api.example.com"],
  "resourceDomains": ["https://cdn.example.com"],
  "frameDomains": ["https://editor.example.com"]
}}}}
```

**Comment 1, on `connectDomains`.** This entry has no scheme. Every origin should start with one, such as `https://` or `wss://`. When Claude meets an entry that it can't read in `connectDomains` or `resourceDomains`, it discards that entry and still applies the others. A request to the discarded origin then fails, and the browser console reports a Content Security Policy error. Please write `https://api.example.com`.

**Comment 2, on `frameDomains`.** The field is the correct one for an editor shown in an `<iframe>`. The declaration alone won't make the embed work, because Claude also has to allow this origin for the connector. Please confirm that before release.

**Comment 3, on the follow-up plan.** The description proposes adding `baseUriDomains` later. Claude ignores that field and keeps the base URI on the app's own origin, so adding it would change nothing.

The corrected object, with one origin of each kind, reads as follows:

```json
{"_meta": {"ui": {"csp": {
  "connectDomains": ["https://api.example.com"],
  "resourceDomains": ["https://cdn.example.com"],
  "frameDomains": ["https://editor.example.com"]
}}}}
```